An Enterprise Admin API key from the wrong organization won't get far when managing Claude Tag with Terraform: a safeguard called the organization pin halts the Anthropic provider on that mismatch. The key must belong to the Claude Enterprise organization named in the provider block. To find that organization's ID, make the organization active in claude.ai and open the Account settings page (**Settings > Account**). Copy the **Organization ID** shown there into `organization_id`. Claude Tag management relies on a beta API limited to Claude Enterprise organizations.